**Recovering a Zoom media stream that drops mid-meeting**

A bot that reads Zoom Real-Time Media Streams (RTMS) depends on two WebSockets, one for signaling and one for media, and it needs a count of how many times it has tried to reconnect. The Zoom plugin's RTMS bot example (`partner-built/zoom-plugin` in Anthropic's knowledge-work-plugins repository on GitHub) keeps that state in one JavaScript object, with the sockets in `signalingWs` and `mediaWs` and the count in `reconnectionAttempt`, initially 0. The class responsible for this mid-stream reconnection is `ResilientRTMSConnection`.

```javascript
const rtms = new ResilientRTMSConnection(rtmsInfo, config);
await rtms.connect();
```